**Q: So Greptile doesn't maintain its own agent plumbing. Where does that engineering time go?**

It goes into the review tools themselves. Since adopting the Claude Agent SDK, Greptile no longer spends that effort on harness infrastructure, the layer that orchestrates its code review agent. Anthropic's case study lists three areas that receive the time instead: better codebase understanding, smarter similarity detection and richer git history analysis. Co-founder and CEO Daksh Gupta summed up the effect: "The Agent SDK has allowed us to ship faster with far more cost effectiveness and allows us to focus deeply on building specialized tooling."